**Limit Claude rather than remove the channel**

Sometimes the advice for keeping Claude off is to leave a Slack channel in Claude Tag and limit Claude in it. Removing this kind of channel may not clear its memory or other data, and the usual look at what the workspace passes down isn't sufficient proof that Claude would remain off. The kind in question is a channel shared across an Enterprise Grid. Claude Enterprise administrators working with the beta Claude Tag API should identify such channels before sending a delete request.